**Self-contained requests in the Model Context Protocol**

For a server to understand a request without remembering an earlier setup exchange, the request has to carry the metadata that setup used to establish, such as the protocol version. Sending that metadata on every request, dropping the initialization handshake, and splitting the handshake's jobs into separate stateless components is the design of SEP-2575, "Make MCP Stateless". This Model Context Protocol (MCP) proposal was created 2025-06-18 and describes its model as stateless-first. It is Final and no longer updated, so the current specification should be checked for any changes made afterward.